`thinking` is the field that holds the configuration for Claude's reasoning on the Claude API, and the effect of each value varies from one model to another. The thinking types are adaptive, extended (deprecated), `"between_tools"` and `"disabled"`. Since models treat values differently, a setting needs checking against the specific model in use. In a tool loop, one setting covers the whole assistant turn: finish the turn, then change `thinking` for the next one. Looking for `thinking` blocks in the response confirms whether Claude thought.